**Five mistaken beliefs about Claude Managed Agents pricing**

**"An open session costs money the whole time."** Runtime, at $0.08 USD per session-hour, is counted to the millisecond and only during the `running` status. A session that is `idle` because it awaits your next message or a tool confirmation adds nothing, and the same is true of `rescheduling` and `terminated`.

**"Whenever the agent waits on me, the meter stops."** Async tools are the exception. If other work continues while a tool call waits for your answer, the session is still `running` and runtime keeps accruing.

**"Fast mode's premium is only a Messages API charge."** An agent with `model.speed` set to `"fast"` brings fast mode premium pricing to its Managed Agents sessions.

**"The rates are the same on every cloud."** Partner-operated cloud platforms don't offer Claude Managed Agents, with Amazon Bedrock as the single exception. Sessions there are billed by AWS, and the Managed Agents rates that Anthropic publishes, including the $0.08 figure above, don't govern them.

**"The same prompt is the same number of tokens on any model."** Session tokens are billed at each model's rates, and the count itself changes with the model's tokenizer, the language and the type of content. The newer tokenizer in Claude 4.7 and later models and Claude Mythos Preview (`claude-mythos-preview`) turns a given text into roughly 30 percent more tokens than earlier models do. Token counting, called with a specific model's ID, reports how many tokens a request uses on that model.